**We have one service in TypeScript and another in Go, and both will manage Claude Managed Agents vaults. Are the SDK method names the same across languages?**

Python and TypeScript share identical names, while Go differs. Vaults, which hold the credentials Anthropic manages for you, sit under the beta namespace in each SDK:

```
Python / TypeScript
client.beta.vaults.create / retrieve / update / list / delete / archive

Go
client.Beta.Vaults.New / Get / Update / List / Delete / Archive
```

When porting between them, `create` becomes `New` and `retrieve` becomes `Get`; the other four are simply capitalized. For the individual secrets inside a vault, Python and TypeScript repeat those six method names under `client.beta.vaults.credentials`, for example `client.beta.vaults.credentials.list`.